Claude Managed Agents is a product for developers: a pre-built agent harness that runs in managed infrastructure. You configure it on the Claude Platform through the Managed Agents API, and access requires a Claude API key. It is a separate product from Claude Tag, which puts Claude in Slack and keeps its settings on claude.ai pages such as `claude.ai/admin-settings/claude-tag`.